In responses, `auth` is a reduced copy of what was sent for a Claude Tag Bundle credential: every secret field is left out. For a `bearer` credential that means each header's `value`. For `basic` it means both `username` and `password`, and for `gcp_service_account_key` it means `key`, the service account's JSON key text. The C# and Go SDKs name the object `Auth`. This is how the Claude Tag API, a beta for Claude Enterprise organizations only, returns credentials.